Six practices make for robust use of Model Context Protocol (MCP) tools in Claude Code plugin commands and agents, according to the plugin-dev toolkit. An author learns the tool schemas through `/mcp` and pre-allows tools appropriately, which is done in a command's `allowed-tools` frontmatter field. Errors get handled gracefully, and performance is optimized through batching and caching. Users receive feedback and clear error messages, and the plugin is tested thoroughly before deployment. This list forms the conclusion of tool-usage.md, titled "Using MCP Tools in Commands and Agents", in the mcp-integration skill within anthropics/claude-plugins-official.